A computer science student has written a Mac app for her study group that gets as far as entering a video session. Her code stops there, and she wonders what turns on the picture and the sound.

In the Zoom plugin for Claude, the macOS Video SDK session join example treats starting media as a separate step after the join call. It goes through two helpers on the SDK object, `videoHelper` for video and `audioHelper` for audio:

```swift
try videoSDK.joinSession(
  sessionName: sessionName,
  userName: userName,
  token: token
)

try videoSDK.videoHelper.startVideo()
try videoSDK.audioHelper.startAudio()
```

Video is started first and audio second, and each call is marked with `try` inside a throwing function. The notes that accompany the example add that media start and stop should be kept tied to session callbacks.